**Worked example: filing six attempts from an overnight eval run**

An invoice-extraction app built on the Claude API was evaluated overnight. Its runner keeps two files. Attempts that yielded scorable output go to `results.jsonl`. Attempts that never did go to a sidecar, `errors.jsonl`, where each entry names one of three failure classes: harness/serving error, timeout, or served-model mismatch.

| Attempt | What happened | File | Treatment |
|---|---|---|---|
| A | Complete answer with a wrong total | `results.jsonl` | Graded as a capability failure |
| B | No response before time ran out | `errors.jsonl` | Class: timeout |
| C | Served by a model other than the one requested | `errors.jsonl` | Class: served-model mismatch |
| D | Answer cut off at `max_tokens` | `results.jsonl` | `stop_reason` recorded, `status: truncated` |
| E | The model refused | `results.jsonl` | Counted in the refusal metric |
| F | `schema_enforcement_failed` stop that the app did not recover from | `results.jsonl` | Graded outcome, tracked separately |

Attempt D qualifies as a result row because text did come back. The `status: truncated` marker lets the report count it and display it while keeping it out of the average, where it would otherwise register as wrong.

Attempts E and F are not errors. The eval grades them, but under a metric of their own, so that these zeros are never summed with a capability zero such as A's. F has one further rule: the partial output left by a `schema_enforcement_failed` stop cannot pass, even if the invoice fields it managed to fill look correct.

Of the six attempts, only A belongs among the capability failures.